"Ship Code Faster with Claude Code on Vertex AI" is an on-demand webinar from Anthropic's claude.com site that connects Claude Code to daily development practice. It explains Claude Code's core capabilities and how they map to real development workflows. Viewers also learn best practices for building with Claude Code on Google Cloud. In addition, the session answers some of the top questions from the developer community about building with Claude on Vertex AI.